Nobody on the weekend shift at an online tutoring marketplace remembers whether any agent was halted during the past week. They need to roll the database back to a backup from seven days ago and don't want a halted agent to start working again.

That uncertainty decides the path. A database restore in self-hosted Claude Managed Agents lifts agent pauses applied after the backup, including pauses that came from risk detection. Unless the team is sure that no agent was paused and no sandbox was force-stopped since the backup, it should follow the "Keep a pause through a database restore" procedure. That procedure sends the operator back to the normal restore steps when it's time to load the backup.

Because the shift can't confirm both conditions, they start with the pause procedure rather than with the plain restore.